When a film festival ends, its ticketing assistant's stored logins are no longer in use. The developer's cleanup tool has two buttons, "Archive" and "Remove", and both currently fire the same request because he assumed that the API had a single way to retire them.

Claude Managed Agents (beta) has two. The logins sit in a vault, a container of credentials that Anthropic manages on the developer's behalf, and deleting a vault is a separate operation from archiving it:

```
DELETE /v1/vaults/{vault_id}            DeleteVault
POST   /v1/vaults/{vault_id}/archive    ArchiveVault
```

"Remove" maps to the `DELETE` request on the vault's own path. "Archive" maps to a `POST` with the `/archive` suffix. In the Go SDK these are `client.Beta.Vaults.Delete` and `client.Beta.Vaults.Archive`. Raw HTTP requests need the header `anthropic-beta: managed-agents-2026-04-01`.